Autotrader, Kelley Blue Book, Manheim, vAuto, Dealertrack, NextGear Capital, CentralDispatch and FleetNet America all belong to the same brand portfolio. The company behind them draws on first-party data and 2.3 billion online interactions each year to serve five groups: car shoppers, auto manufacturers, dealers, lenders and fleets. It is Cox Automotive, profiled in an Anthropic customer case study about its use of Claude.